`tool_use` is the `stop_reason` that permits running the tool calls in a Claude API response; under any other value, leave them alone. On a stream, also wait for the `message_stop` event, since the final message from a stream helper can end in a `tool_use` block with incomplete input. This matters with structured outputs on Claude Opus 5.6 and Claude Sonnet 5.6, where a successful response can also contain fewer calls than Claude made.

```python
if response.stop_reason == "tool_use":
    ...  # run the tool calls
```